For a Zoom web SDK page served through Nginx, the headers that SharedArrayBuffer needs can be added in the server config. Inside `location /`, one line reads `add_header Cross-Origin-Opener-Policy same-origin;` and the next reads `add_header Cross-Origin-Embedder-Policy require-corp;`. Together these set COOP and COEP, and they form the Nginx example in the Zoom plugin's Web SDK Embedding guide for Claude.